**Exercises: predict the outcome of a server-side fallback request**

In each case an app calls the Claude Messages API with `claude-opus-5-6`, `fallbacks="default"` and the beta `server-side-fallback-2026-07-01`. That combination enables server-side fallback, in which the API retries a refused request on a model that Anthropic recommends.

**A.** A safety classifier declines the request before any text is produced, and a fallback model answers. The app measures time to first byte. What does the number cover?

*Answer.* It includes the declined attempt as well as the wait for the fallback model's first output.

**B.** The app extracts invoice fields with structured outputs. Can it assume that a refusal triggers another attempt?

*Answer.* No. With structured outputs, a refusal can come back with no further fallback attempt. Strict tool use carries the same warning.

**C.** The developer uses the SDK's beta tool runner and never configured a message thread. Do thread caveats apply?

*Answer.* Yes. The beta tool runner uses a thread by default, and on a thread the API might skip a fallback model.

**D.** Resumable Messages is on, and a fallback model takes over text that was interrupted. Does it pick up mid-sentence?

*Answer.* No. The fallback model begins the interrupted text again.

**E.** With Resumable Messages on, a long report stops at `max_tokens`. The request that resumes it is refused. Which fallback model runs?

*Answer.* None runs. A request that resumes after `max_tokens` gets no fallback, and neither does one that resumes after the server timeout.